**Who checks the audience in TypeScript and Python MCP servers**

Audience checking is the verifier's job in a Model Context Protocol (MCP) server built with the TypeScript or Python SDK, where token validation happens in a verifier you supply. Confirm the token's `aud` first, and only then return a `resource` value, since the SDK never looks at the audience. What the SDK can do is match that returned `resource` against your server's URL, which it does when `expectedResource` is set in TypeScript or `validate_token_resource` is set in Python.